On the bus home, Devon opens the Claude app to check on a migration he left running in Claude Code, and the session shows as offline. His office computer is still on, but he quit the terminal on his way out.

That's how Remote Control behaves. It lets you steer a local Claude Code session from a phone or browser, and the work itself stays on your machine. Two conditions must hold: the computer stays on, and the `claude` process keeps running. Closing the terminal or stopping the `claude` process takes the session offline. Sleep is treated differently: when a laptop sleeps or its lid closes, Claude Code reconnects automatically once the machine is back online. Next time, Devon should leave both the computer on and the terminal open.